`zoom-video-sdk-unity`, the Unity skill in the partner-built Zoom plugin for Claude, sets `user-invocable: false` in its frontmatter, the YAML block at the top of its `SKILL.md`. The same block lists five trigger phrases for the skill:

```yaml
user-invocable: false
triggers:
  - "video sdk unity"
  - "zoom unity sdk"
  - "unity custom video"
  - "unity video session"
  - "unity video wrapper"
```